A game studio's release engineer is writing a go/no-go checklist for the asset-library server that the team uses from Claude Enterprise. The draft has one item, "pods are running", and the engineer suspects that it's too loose now that traffic leaves through an HTTP forward proxy.

A Helm install of an MCP tunnel passes verification when three conditions hold together:

- Each gateway pod shows `2/2` under `READY`.
- The tunnel client's `relay authenticated` log lines, which show that Anthropic accepted the connect token, list your route names.
- No `at capacity` line appears.

The evidence comes from these commands, with another install name replacing `mcp-tunnel` if the install has one:

```bash
kubectl -n mcp-tunnel get pods -l app.kubernetes.io/component=gateway
kubectl -n mcp-tunnel logs -l app.kubernetes.io/component=gateway -c tunnel-client --prefix --tail=-1 |
  grep -E "relay authenticated|at capacity"
```

A test with a tool call follows. Confirming that the proxy is used takes the separate `doctor` check.